**Authenticating a curl call that lists agent versions on Bedrock**

*Question:* I figured I'd use an Anthropic API key to list my agent's versions on Amazon Bedrock. Is that right, or does it want something from AWS?

*Answer:* Anthropic's curl example for the beta List Agent Versions endpoint on Amazon Bedrock (`GET /anthropic/v1/agents/{agent_id}/versions`, part of Claude Managed Agents) uses AWS credentials and contains no Anthropic API key. It signs the request with AWS SigV4, using three curl options:

```bash
--aws-sigv4 "aws:amz:$AWS_REGION:bedrock" \
--user "$AWS_ACCESS_KEY_ID:$AWS_SECRET_ACCESS_KEY" \
-H "x-amz-security-token: $AWS_SESSION_TOKEN"
```

The `--aws-sigv4` option names the Region and `bedrock`. The `--user` option joins the access key ID and the secret access key with a colon. The `x-amz-security-token` header carries the AWS session token.